The status of the session event stream in Claude Managed Agents is beta, and its beta header is `managed-agents-2026-04-01`. Four platforms offer the feature, each of them in beta:

- Claude API
- Amazon Bedrock
- Claude Platform on AWS
- Claude Models on Google Cloud (Anthropic managed)

The stream is the channel that an application opens to follow an agent session in real time.